Two batches of test questions are waiting for review at an orchestra's box office, which runs a Claude-powered ticketing assistant. One batch came through an adapter on the team's existing test script and is already formatted as rows like those in `results.jsonl`. The other is a loose list typed by a ticket clerk.

The Claude API skill's build-eval workflow (`/claude-api build-eval`) handles them differently. Cases already in its results row shape need no new review document: run the report builder on them and open the resulting `report.html`. For the clerk's list, the default is a markdown file with a table (`id`, `tags`, `expected`, path of any attached file) followed by one section per case.

If the box office already reads prompts and transcripts in some viewer or notebook, that existing tool is preferred. A hand-written HTML page is not an option for either batch.